In-house counsel and firm associates tend to revise different parts of the practice profile, the setup file of Anthropic's litigation-legal plugin. A firm associate most often returns to the case theory, above all its pivot fact, and to the house brief style that was extracted from the seed brief shared in setup. An in-house lawyer most often changes the outside counsel bench and the severity × likelihood thresholds. This breakdown is the claim of the plugin's `cold-start-interview` skill in the claude-for-legal GitHub repository, which has Claude pass it on once the profile is written.